**Archiving and Cloud Recording compared in the Zoom Meetings API**

The Meetings reference in the partner-built Zoom plugin (anthropics/knowledge-work-plugins on GitHub) lists archived files and cloud recordings under two different tags, or endpoint groups. Their paths differ in ways that matter when writing requests. Operation IDs appear in parentheses.

| Task | Archiving | Cloud Recording |
|---|---|---|
| Broad listing | `GET /archive_files` (`listArchivedFiles`) | `GET /users/{userId}/recordings` (`recordingsList`) |
| One meeting's files | `GET /past_meetings/{meetingUUID}/archive_files` (`getArchivedFiles`) | `GET /meetings/{meetingId}/recordings` (`recordingGet`) |
| Delete for a meeting | `DELETE /past_meetings/{meetingUUID}/archive_files` (`deleteArchivedFiles`) | `DELETE /meetings/{meetingId}/recordings` (`recordingDelete`) |
| Act on one file | `PATCH /archive_files/{fileId}` (`updateArchivedFile`) | `DELETE /meetings/{meetingId}/recordings/{recordingId}` (`recordingDeleteOne`) |

The identifiers are the first difference. A meeting's archived files are addressed by meeting UUID under `/past_meetings`, whereas getting or deleting its recordings uses the meeting ID under `/meetings`.

Single-file operations differ too. The PATCH on an archived file updates its auto-delete status. The DELETE on a recording removes one recording file for a meeting or webinar.

Each tag also has operations of its own. Archiving offers `GET /archive_files/statistics` (`getArchivedFileStatistics`) for archived file statistics, and `GET /meetings/{meetingId}/jointoken/local_archiving` (`meetingLocalArchivingArchiveToken`), which returns a meeting's archive token for local archiving. Cloud Recording has two recovery calls, both made with PUT. `PUT /meetings/{meetingId}/recordings/{recordingId}/status` (`recordingStatusUpdateOne`) recovers a single recording. `PUT /meetings/{meetingUUID}/recordings/status` (`recordingStatusUpdate`) recovers meeting recordings, and it takes the meeting UUID where the other meeting-level recording paths take the meeting ID.